Oksana runs a support agent on Claude Managed Agents, and her team lead asks how many tokens a typical ticket session consumes. She looked at the spans for each agent turn in her monitoring backend and found no usage numbers on them.

The usage lives on other OpenTelemetry spans that the Claude API sends to a Console telemetry destination. To total a session's tokens, she sums its `anthropic.model_request` spans, one per model call with the `gen_ai.usage.*` attributes, together with its `anthropic.session.outcome_evaluation` spans if she uses outcomes. The `anthropic.session.turn` spans carry no usage attributes. Grouping by `anthropic.session.id` gathers one session across requests and traces.

API spans are in beta and available on the Claude API only. Delivery is at least once, so she dedupes on trace ID plus span ID, and she uses the Usage and Cost API for actual accounting.